**Q: My pull request changes part of the API surface in anthropic-sdk-python. Which docs do I have to touch, and what do I call the package in them?**

The repository's CLAUDE.md guide asks contributors to keep three things accurate when the API changes: docstrings, `helpers.md`, and `tools.md`. Check each of them against your change.

For wording, remember who the audience is. The guide says public docs are for users, and two things follow. The package is called "Anthropic SDK for Python", and the internal layout of the codebase is left out of the text.